**Q: Zoom Meeting SDK signature: which fields have to agree with the join call?**

Two fields: `meetingNumber` and `role`. The Meeting SDK preflight runbook in the partner-built Zoom plugin, found in Anthropic's knowledge-work-plugins repository, says to confirm that the values of `meetingNumber` and `role` in the signature payload match the ones sent in the join request.

This check sits in the runbook's step on the signature path, next to generating the signature server-side with the SDK Secret. It matters for diagnosis too, because the runbook's decision tree names a signature payload mismatch, along with an expired signature, as the cause to suspect when a join fails quickly.